**Q: Why does inventory-planner show two sales rates per item? One average seems like enough.**

A: Each window answers a different question. The inventory-planner skill, from Anthropic's Small Business plugin, computes both for every item. The 7-day velocity is units per day over the last week, and it catches what is happening now. The 28-day velocity is units per day over four weeks, and it serves as the stable baseline. When the two disagree, the skill treats the gap as information. An item selling three times its 28-day rate this week is either trending or had one bulk order, and those two situations call for different responses. A single average would hide that disagreement.